**Need a special model ID or an older Claude for the OpenAI client?**

*Is there a dedicated "compatible" model? Or can I pass `claude-opus-4-6`?*

There is no dedicated model. OpenAI SDK compatibility is available on every Claude model, and on the Claude API it falls under the Messages API with the status Available for all models. Put a regular Claude model name in `model`, such as `claude-opus-4-6`, `claude-sonnet-5-6` or `claude-fable-5-2`.

Parameter handling still varies by model. Claude 4.7 and later models and Claude Mythos Preview return a 400 error for a `temperature` below 1 or a `top_p` other than `0.99`, so omit both there. The compatibility layer is intended primarily for testing and comparing capabilities, and the full feature set is in the native Claude API.